"Slide four needs a different technical summary, and my manager wants the title reworded." Amara, an account executive, used to collect notes like these by email and apply each one herself the night before a meeting.

Decks and documents that Claude creates for sales work can be finished together with a team. Amara's colleagues have two ways to contribute. Her sales engineer can edit a slide directly, which suits the technical summary he wants to rewrite in his own words. Her manager can leave a comment asking Claude to make a change, such as rewording the title. A review deck is a typical case: other people, including her manager, can comment on each slide before the meeting takes place.